**Q: Which field shows whether employees can spin up their own Claude orgs with a company email? Is that the same thing as invites?**

They are two separate settings in the Claude Compliance API response of `GET /v1/compliance/organizations/{organization_id}/settings`. `organization_creation_blocked` ("Restrict organization creation") reports whether people with an email address on a verified domain are blocked from creating organizations, and that block includes personal accounts. It describes the whole parent organization, so it is returned only to API keys that are not restricted to a single organization, and it is true only while the parent organization has a verified domain.

Invitations are covered by `member_invites_enabled` ("Member invites"), which says whether members can invite people by email.